The month-end-prep skill in Anthropic's small-business plugin sets three rules for negative amounts from a payment processor such as PayPal. Claude separates inflows (positive) from outflows (negative) before reconciling. It matches negative processor amounts against QuickBooks credit memos or refund transactions, not against deposits. It flags an unmatched negative only if no credit memo exists in QuickBooks.